# Code review: a Python agent moving from Claude Opus 4.8 to Claude Fable 5.2

The pull request switches a Messages API agent to `claude-fable-5-2`, turns on fast mode, and keeps Claude Opus 4.8 for retries.

```python
params = {"model": "claude-fable-5-2", "speed": "fast"}
retry_params = {**params, "model": "claude-opus-4-8"}

answer = response.content[0].text
```

**The retry inherits `speed`.** Fast mode is an opt-in feature that Claude Fable 5.2 supports at fast mode prices. Claude Opus 4.8 lacks it, and `speed: "fast"` produces an error there. Strip the key:

```python
retry_params = {**params, "model": "claude-opus-4-8"}
retry_params.pop("speed", None)
```

**The first block may not be text.** Claude Fable 5.2 can place `thinking` blocks ahead of `text` blocks. Filter on `type`:

```python
answer = "".join(b.text for b in response.content if b.type == "text")
```

That filter is for extracting the answer only. When the tool loop sends tool results, it must include the `thinking` blocks unmodified, even those that are empty.

**Stored conversations keep their value.** Sessions begun on Claude Opus 4.8 can continue on the new model with their reasoning intact, because Claude Fable 5.2 reads thinking blocks from earlier Claude Opus 4.8 turns.

**Advice logging has to go.** The agent uses the advisor tool (beta), in which the executor model gets advice from a second model, and it logs the advice text. That worked with a Claude Opus 4.8 executor paired with a plaintext advisor such as Claude Opus 4.8. A Claude Fable 5.2 executor accepts only `claude-fable-5-2` or `claude-mythos-5-2` as advisor. Both deliver an encrypted `advisor_redacted_result` block whose text the client cannot read, so remove the dependency.